**The `write:project_tags` scope**

`write:project_tags` is the scope that an Admin API key must carry to call Update Project Tags, the Claude Admin API method that sets or removes a project's tags at `POST /v1/organizations/apps/projects/{claude_project_id}/tags`. The key also has to be an organization-level Admin API key, which is the credential the endpoint accepts. Project tagging through the Admin API is in beta, and it is available to eligible Claude Enterprise organizations.